**I prototyped our Claude federation setup in Python and now want shell one-liners. How do the `ant` CLI commands map to the SDK?**

There are three Workload Identity Federation (WIF) resource types in the Claude Admin API, and each has a Python SDK namespace with a matching `ant` CLI command group:

| Resource | Python SDK | `ant` CLI |
| --- | --- | --- |
| Service accounts | `client.organization.service_accounts` | `ant organization:service-accounts` |
| Federation issuers | `client.organization.federation.issuers` | `ant organization:federation:issuers` |
| Federation rules | `client.organization.federation.rules` | `ant organization:federation:rules` |

Watch two details when translating. Service accounts sit directly under `organization`, while issuers and rules are nested under `federation`. Python spells the first with an underscore, and the CLI uses a hyphen. Both tools need an OAuth token with the `org:admin` scope, since Admin API keys are not accepted on these endpoints.